A construction bidding app bundles several tender documents into one question for Claude. Each file is modest by itself, yet the developer needs to know how much can safely travel together.

PDF support on Claude Platform has two ceilings. A request can be at most 128 MB on the first-party Claude API, and that figure varies by platform. A request can also hold at most 600 pages, which drops to 100 pages when the request's context window, the amount of content the model can take in, is under 1M tokens.

Both ceilings count the entire request payload and not each file separately, so any other content sent alongside the PDFs counts too. Three 250-page tenders total 750 pages and must be spread over more than one request. For large files, uploading through the Files API and referencing by `file_id` keeps the payload small.